**The `client.messages.create` call used for reranking**

`client.messages.create`, from the `anthropic` Python library, sends the reranking request in the Claude Cookbook's "Retrieval augmented generation" guide (July 2, 2024). Reranking here means having Claude reorder documents found by vector search. The call selects `claude-haiku-5-5`, sets `max_tokens` to 1024, passes the reranking prompt as a single user message, and lists `</relevant_indices>` as a stop sequence.

```python
response = client.messages.create(
    model="claude-haiku-5-5",
    max_tokens=1024,
    messages=[{"role": "user", "content": prompt}],
    stop_sequences=["</relevant_indices>"],
)
```